Imports first, executable code second, type definitions last: that order lets a top-level-statement `Program.cs` compile when it calls the Claude API through the Anthropic C# SDK. Every `record`, `class` and `struct` moves below the final statement, to the end of the file. The layout below breaks the rule, because its record sits above the line that creates the client:

```csharp
using Anthropic;

record City(string Name);            // wrong position

var client = new AnthropicClient();
```

The compiler rejects it with CS8803, whose meaning is that top-level statements must precede type declarations.